**Q: When Claude calls a tool in a streamed response, do I have to wait for all the arguments before I know which tool it is?**

You don't. In a streamed Messages API response, the tool's name comes first and its input follows in pieces. It works like a friend reading out a phone number: they say "Here's the plumber's number," read the digits a few at a time, and then say "That's it." For a call to a tool named `lookup_project_status`, your code receives that name in the opening event, and the project ID that Claude passes as input arrives afterward in fragments.